Messages API streaming on Claude Platform lets the model begin sending its response before the full output is finished. The response reaches the client in increments, and those increments travel as server-sent events. An application can process the output as it comes in, for example by updating its user interface or by carrying out other tasks in parallel.